**Project chats always open in Manual mode, right? Mine in Claude Desktop on third-party (3P) switched to Auto after an update, and I assumed it was a bug.**

That is expected behavior. A project chat, where Claude starts a thread for each piece of a project's work, started in the **Manual** permission mode before Claude Desktop 19.56994.0. From 19.56994.0, it starts in **Auto** when `autoModeEnabled` is `true` and the model can run Auto mode. The rule covers project chats that users already have, which explains the change in yours.

There is one exception: if the user has picked another mode for that chat, the choice stands. Where `autoModeEnabled` is `false` or unset, a project chat still starts in **Manual** on any version.